A lab head named Oskar saw a high score in a model announcement and concluded that the model could take over his group's sequencing data analysis. He had not checked what kind of test produced the number.

The Claude Academy course AI Fluency for Scientists (beta) cautions against this leap. A benchmark is a standard test given to AI models, and its score only tells you about what that benchmark tests. The course's advice is to find out what a benchmark tests before trusting its score.

Its own examples show why. GPQA tests expert knowledge through multiple-choice questions, while BixBench tests analyzing data by having the model run real biology analyses. Oskar should first identify which benchmark the announced score came from, then check whether it tests data analysis at all.